IRB reporting, as Anthropic's clinical-trial-protocol skill describes it, covers three kinds of event sent to the institutional review board (IRB): serious adverse events (SAEs) that are both unexpected and related, deaths, and protocol deviations involving increased risk. The deadline follows the IRB's own requirements, and the skill notes that it is typically within 5-10 calendar days for unexpected related SAEs. In addition, a summary of all SAEs goes into the annual continuing review.